**Q: During a load test against Claude Sonnet 5.6 we got 429s and 529s on requests that use a JSON schema. Aren't schemas compiled once and cached for a day?**

That is the general rule for structured outputs in the Claude API, the feature that holds a response to your JSON schema. A new schema pays a one-time compilation cost, which shows up as extra latency on its first request, and later requests with the same schema use a 24-hour cache.

Claude Opus 5.6 and Claude Sonnet 5.6 are the exception. They can compile the same JSON output schema (the one in `output_config.format`) again on a later request, and compiling often can return a 429 or 529 error. On those two models, don't assume that a schema you already sent is done compiling.